**What limits git and GitHub API traffic in Claude Tag**

In an Anthropic-hosted environment, the repositories an admin granted to a Claude Tag channel determine what Claude's git operations and GitHub API requests can reach. Allowlisting a hostname with a domain entry, adding a connector, or changing the environment's network access level doesn't affect this traffic. The limit isn't absolute, because cloning a public repository that was never granted may still work with git. These requests follow their own rules because they travel through a separate GitHub proxy.